A Code session that didn't arrive after a Claude Desktop on third-party (3P) import can often be recovered, provided it didn't run on an SSH host or in Windows Subsystem for Linux (WSL). The order is to copy the session's folder, trust it, repeat the import with the same file, and choose **Import as my own**. From version 5.1231.0, the last screen tells the user which folders are still waiting, under **Folders with Code sessions not imported yet**.